The ticket filed by a developer at a car-wash booking service reads: "Please add case-review permissions to our existing admin key." She wants a script to read and answer the cases Anthropic sends, and that key was made before the feature reached her organization.

The ticket asks for something that can't happen. On Claude Platform, a Console Admin API key gets access to the Safety Cases API (beta, part of the Compliance API) only if it's created while the API is available to the organization. An earlier key never gains the access, and a test organization's keys don't get it.

Instead, with the Compliance API turned on, an organization admin creates a new Console Admin API key. There are no scopes to select. The key automatically receives `read:compliance_review_cases` and `write:compliance_review_cases`. Every such key gets this access, so limit who can create and hold them.